In the TRES Finance plugin for Claude Code, the tres-cost-basis skill specifies how Claude should lay out assets that have cost basis data, that is, rows whose `costBasis` field is not null. They appear in a table with five columns: Asset, Wallet, Holdings, Cost Basis ($) and Realized P&L ($), where P&L means profit and loss. Rows are sorted by absolute realized P&L, descending. Gains are marked green or with +, and losses red or with -.